# Comparing Claude's Output Options: Files, Visuals, Designs, Decks, and Docs

The new Claude experience merges Claude Cowork and chat, so any conversation can produce a deliverable. It is rolling out on Pro, Max, and Ultra plans and is available on Team and Enterprise where Chat and Cowork unified is turned on. The table matches common needs to what Claude can make.

| Need | What to ask for | What happens next |
|---|---|---|
| A report to use elsewhere | A document file | Download it or have Claude refine it |
| Calculations | A spreadsheet with working formulas | Download it or have Claude refine it |
| A deck for PowerPoint | A presentation file | Open it in PowerPoint |
| An explanation you can see | A chart, diagram, or interactive visual | Claude builds it in the conversation |
| On-brand visuals or mockups | Claude Design (paid plans) | Edit, then share by link or export |
| A presentation for an audience | Claude Slides (paid plans) | Edit, then share by link or export |
| A living document written with Claude and your team | Claude Docs (paid plans) | Edit, then share by link or export |

Claude Design, Claude Slides, and Claude Docs suit work that other people will see. With each of them, you may change the result by hand or describe the change and let Claude make it.

Repeated deliverables are a good match for skills. A skill teaches Claude how you like a task done, and Claude follows those steps each time that task comes up, which suits something like a monthly report built the same way. Plugins go wider by bundling skills and connectors for a particular role.